**Connectors vanished after the company server file arrived**

A data analyst named Oren had been using his claude.ai connectors from Claude Code. The morning after IT rolled out a `managed-mcp.json` file with the company's MCP servers, the connectors were gone. He tried to bring them back by editing his personal settings.

The key that addresses this is `allowAllClaudeAiMcps`. It makes Claude Code load the claude.ai connectors that it fetches itself alongside a deployed `managed-mcp.json`, instead of suppressing them. The company's servers and the connectors are then available together.

Oren can't enable it himself. `allowAllClaudeAiMcps` is managed-only: Claude Code reads it only from a managed source, the settings an organization deploys to developers, and placing it in a user or project settings file has no effect. His next step is to ask IT to set it in the managed settings, such as the `managed-settings.json` file.